# Worked example: reading one usage item

This item comes from a time bucket's `results` array in a response from Get Messages Usage Report (`GET /v1/organizations/usage_report/messages`). The endpoint is part of the legacy Usage and Cost API, and new integrations should use `GET /v1/organizations/analytics/usage`.

```json
{
  "account_id": "user_01WxYzAbCdEfGhJkMnPqRsTu",
  "api_key_id": "apikey_01BcDeFgHjKmNpQrStUvWxYz",
  "cache_creation": {
    "ephemeral_1h_input_tokens": 0,
    "ephemeral_5m_input_tokens": 0
  },
  "cache_read_input_tokens": 200,
  "context_window": "0-200k",
  "inference_geo": "global",
  "model": "claude-opus-5-5",
  "output_tokens": 500,
  "server_tool_use": {
    "web_search_requests": 10
  },
  "service_account_id": "svac_01Hk3R9TWxq7CfQak00OiVw4",
  "service_tier": "standard",
  "speed": "standard",
  "uncached_input_tokens": 1500,
  "workspace_id": "wrkspc_01AbCdEfGhJkLmNpQrStUvWx"
}
```

Start with the measurements. The item records 1,500 uncached input tokens, 200 input tokens read from the cache and 500 output tokens. Cache creation is reported in two parts, `ephemeral_1h_input_tokens` and `ephemeral_5m_input_tokens`, and both are zero here. The `server_tool_use` object covers server-side tools and shows 10 web search requests.

The other nine fields are dimensions, which say what the usage belongs to. Five describe the kind of request: the model is `claude-opus-5-5`, the context window class is `0-200k`, the inference geo is `global`, and both the service tier and the speed are `standard`. Four are identifiers, recognizable in this item by prefix: `user_` in `account_id`, `apikey_` in `api_key_id`, `svac_` in `service_account_id` and `wrkspc_` in `workspace_id`.

Every dimension is filled in here for illustration. In a real response, any dimension that the request leaves out of `group_by[]` comes back as `null`, so a parser must accept `null` in all nine.